**Q: My criterion weights add up to 94. I assume the trade-study-report skill just rescales them to 100 and carries on?**

It doesn't. The trade-study-report skill in the Claude for Manufacturing plugin requires the weights, meaning the percentages that set how much each criterion matters, to sum to 100. Where they don't, it tells Claude to show the total, stop and ask you, and not to normalize silently. The skill's reasoning is that a total like 94 or 108 is either a typo or an intentional statement that something was left out. In its words, silently rescaling to 100 "picks an answer to a question nobody asked." Expect to be shown the 94 and asked about it before any totals are computed.